A 400 error on `fallbacks` may trace to the Claude API beta header. Only two `server-side-fallback` betas accept the field. Both take lists, count as fallback credit betas (a refusal carries token fields), and use standard speed when the request's `speed: "fast"` is unsupported. If the error concerns `"default"`, or `thinking`, effort or task budget that a fallback model doesn't support, suspect the older one; for those settings, put the whole field on the entry. That older beta also reads an entry's `null` as not set and swaps in its `output_config` whole, where `server-side-fallback-2026-07-01` combines fields. It is `server-side-fallback-2026-06-01`.